A freight brokerage on Claude Enterprise wants its dispatchers to query an internal load-tracking server from claude.ai. The server speaks MCP (Model Context Protocol) and lives inside the company network. The platform engineer is unsure how much of the job she can finish alone.

An MCP tunnel fits, and its setup is split between two people. The engineer deploys the tunnel stack to Kubernetes with Helm, Argo CD, `kubectl apply`, or Kustomize, running the commands in bash or zsh. Someone with the Owner or Primary Owner role carries out the steps in claude.ai, such as creating the tunnel and its tokens. She should line up that person before she starts.

Had the brokerage planned to run the stack on a Linux host rather than a cluster, the tunnel would be set up with Docker Compose instead.